# Questions and answers: what a client hears back from a C# MCP server

These answers cover an MCP server that uses the MCP C# SDK with ASP.NET Core's JWT bearer authentication on .NET 10. Signing keys are the keys, downloaded from the authorization server, that the MCP server uses to check token signatures.

**How often are the signing keys fetched again?**
ASP.NET Core refreshes them every 12 hours. A token that carries an unknown key also triggers a download.

**What does a client see right after the authorization server starts using a new key?**
It sees `401` until the download completes. By default such a download happens no more than once in five minutes, so the refusals can last that long. Setting `options.RefreshInterval = TimeSpan.FromSeconds(30)` in `AddJwtBearer` narrows the window.

**What if the MCP server has never obtained any keys?**
With no extra handling, ASP.NET Core replies `401`. To reply `500` instead, add this member to `JwtBearerEvents`:

```csharp
options.Events = new JwtBearerEvents
{
    OnAuthenticationFailed = context => context.Options.ConfigurationManager!
        .GetConfigurationAsync(context.HttpContext.RequestAborted),
};
```

`GetConfigurationAsync` throws if the keys were never downloaded, and that exception becomes the `500`.

**What comes back when a tool marked `[Authorize]` refuses the caller?**
The C# SDK allows per-tool authorization through that attribute, and a failed check produces a JSON-RPC error. No `403` challenge accompanies it.

**Why does the missing `403` challenge matter?**
Clients use that challenge to start step-up authorization, meaning a request for a scope that their token lacks. A failed `[Authorize]` check on a tool gives them no such starting point.